**Decision guide: hosted or self-hosted Claude Code sessions**

Anthropic's self-hosted environments for Claude Code, in public beta as of August 6, 2026, run sessions on an organization's own infrastructure. Four questions help in choosing between them and the hosted offering.

**1. Is there a requirement that the hosted offering does not fit?** Anthropic strongly recommends the hosted offering for most enterprises, since it is operationally simple and leaves no infrastructure to run or maintain. Self-hosting is meant for teams whose network, tooling or compliance requirements call for agent execution to stay on infrastructure they control.

**2. Do the usual reasons apply?** Anthropic reported that organizations in its preview program adopted self-hosted environments for a few key reasons: network access, customizability and compliance. Compliance here means that source code and build artifacts stay on infrastructure the organization controls.

**3. Is the data boundary understood?** Repository checkouts, build artifacts, secrets and any files a session creates or modifies remain on infrastructure the organization provisions. The conversation does not. Prompts, responses and tool results, which can include code that Claude reads, are sent to Anthropic for inference, and the session transcript is stored so that a session can be picked up from any surface.

**4. Is there an owner?** Teams that self-host should plan to staff engineering for setup and ongoing maintenance. Anthropic advises assigning this to a platform, developer experience or developer productivity team. The duties include building and maintaining the image for runners (the long-lived processes that pick up sessions), updating the runners, and running the orchestrator that starts and stops them if on-demand mode is used.